`zp-make-call` is the message type a host page uses to place a call through Zoom Phone Smart Embed in the partner-built Zoom plugin's Smart Embed postMessage Bridge Pattern example. Its `data` object carries three fields: `number`, `callerId` and `autoDial`, which the example sets to `true`. The message goes to the embedded phone iframe with `ZOOM_ORIGIN`, `'https://applications.zoom.us'`, as the target.

```javascript
function makeCall(number, callerId) {
  iframe?.contentWindow?.postMessage({
    type: 'zp-make-call',
    data: { number, callerId, autoDial: true },
  }, ZOOM_ORIGIN);
}
```